After repairing a worker host whose memory store mount failed, you still need the stalled session to try again. In a Claude Managed Agents self-hosted sandbox, such a session turned `idle` with `requires_action` soon after the claim, without any error event, because the worker failed its work item. Order matters here: correct the host problem shown in the worker log, and only afterward trigger the retry. The trigger is `user.interrupt`, which puts the work back on the queue so that the following claim attempts the mount again.